**Decision guide: does the CourtListener plugin for Claude fit your research?**

Four questions help match a research need to what the Claude marketplace listing says about the CourtListener plugin.

**Are you among the users it names?** The listing describes the plugin as suited for five groups who need fast, reliable access to primary legal sources: attorneys, legal researchers, journalists, academics and pro se litigants (people representing themselves in court).

**Is the material you need covered?** By the listing's account, Claude gains access to millions of U.S. court opinions through the plugin, together with PACER dockets, judge profiles, oral arguments and citation data. Case law search spans both federal and state courts in the United States.

**Does your task match one of its functions?** The plugin supports four:

1. searching case law
2. retrieving full case metadata
3. extracting legal citations and verifying them against a canonical database
4. setting up alerts for new opinions or docket updates

An academic looking for state court opinions on a topic would rely on the first function, and a journalist following a case would rely on the fourth.

**Is citation checking central to the work?** If so, three of the plugin's tools are devoted to citations: `extract_citations`, `analyze_citations` and `resume_citation_analysis`. An attorney who wants the citations in a draft brief pulled out and verified against CourtListener's canonical database is asking for the kind of work that this group covers.